**Q: I've run hiring loops for years, and everyone ends up handing out 4s. My understanding is that the job-post-builder skill only asks for written descriptions at scores 1, 3 and 5. Correct?**

Correct. The interview guide reference in the job-post-builder skill of Anthropic's small-business plugin uses a 1–5 scale and says to write out behavioral anchors for the 1, the 3 and the 5 of each competency. A behavioral anchor is a description of what a candidate's conduct looks like at that score.

The reference gives three reasons. Anchors give interviewers a shared frame of reference, they prevent grade inflation, which is the drift you describe, and they keep interviewers from just using their gut.